**Does user profile attribution work outside plain Messages calls on the Claude API?**

*We count tokens, run Message Batches mixing all our customers, and use the OpenAI SDK with `user_profile_id` in the body. All good?*

Two of those need changes. The `anthropic-user-profile-id` header, which carries an end customer's `uprof_` ID, is sent identically on token counting, Message Batches and OpenAI SDK compatibility requests. On `/v1/chat/completions`, though, a `user_profile_id` in the request body is ignored, so move the ID to the header. Mixed batches are the other problem: the header on a batch covers every request inside it. Split your work so that each batch contains requests for only one end customer.